**Q: Which ID should I read from `default` or `slack_default` when checking the origin of a guest policy or instructions in the Claude Tag Slack workspaces Terraform data source?**

There is none to read. In the Anthropic Terraform provider's `anthropic_beta_claude_tag_slack_workspaces` data source, the schema lists no nested fields for the `default` and `slack_default` levels under `items.sources.guest_policy` and `items.sources.instructions`. The other four settings levels each carry an identifier. Both `slack_channel` and `slack_parent_channel` have `slack_channel_id`, which starts with `slch_`. The `slack_workspace` level has `slack_workspace_id`, which starts with `slws_`. For `slack_grid_channel`, a nested `slack` attribute holds Slack's own `channel_id` and `workspace_id`.